A crossword-generator business runs on a standalone Claude Console organization. Its developer maintains an admin script and would like the same credential to fetch organization events, and perhaps chat contents later.

A Console Admin API key (`sk-ant-admin01-...`) handles the first part. An organization admin creates it on the Admin keys page of the Claude Console, `platform.claude.com/keys/admin-keys`, and it works with both the Admin API and part of the Compliance API.

Inside the Compliance API, its reach stops at the Activity Feed and Safety Cases. Safety Cases access carries a timing condition: the key has to be created while the Safety Cases API is available. Chats, files and projects are outside its range and take a Compliance Access Key, which only organizations in a Claude Enterprise tenant can provision. The standard order for a standalone organization is to enable the Compliance API first and then create a new Admin API key.